**Q: Can the Anthropic Java SDK run on something other than OkHttp, or is it baked in?**

It isn't baked in. The core logic lives in `anthropic-java-core`, an artifact with no OkHttp dependency, and the client classes it exposes work with any HTTP client. Plugging in your own takes three steps:

1. In your build, remove `anthropic-java` and depend on `anthropic-java-core` instead.
2. Write a class of your own that implements the SDK's `HttpClient` interface.
3. Build the client by constructing `AnthropicClientImpl` (synchronous) or `AnthropicClientAsyncImpl` (asynchronous) with that class.

The dependency swap matters because `anthropic-java` bundles the core with `anthropic-java-client-okhttp`, which is the piece that depends on OkHttp. Depending only on the core keeps that unneeded dependency out of your build.